**How can an agent threat-model software when the code says nothing about how it's deployed?**

The Claude Cookbook vulnerability detection agent (April 2026, Python Claude Agent SDK, `claude-opus-4-7`) handles this with two turns of a single `ClaudeSDKClient` session. First comes the bootstrap turn. Claude reads the code with the built-in `Read` tool and drafts the system context, assets, entry points and trust boundaries, threats, and a list of open questions that the code can't answer. Next is the interview turn, in which the application owner answers those questions. In the notebook, the answers cover deployment, attacker control of the input, and blast radius. Claude then refines the likelihood and impact of the threats and writes `THREAT_MODEL.md` next to the target.